**Hooks in settings.json can only run shell scripts, right? I want my Agent SDK agent to notify a web endpoint.**

Shell scripts are one of five options. Filesystem hooks, the ones defined in `settings.json` that the Claude Agent SDK loads through `settingSources`, support these types:

- `"command"` runs a shell script.
- `"http"` sends a POST to an endpoint.
- `"mcp_tool"` calls a tool on a connected MCP server.
- `"prompt"` has an LLM evaluate a prompt.
- `"agent"` spawns a verifier agent.

For your case, `"http"` is the match, because it posts to an endpoint directly. Check that `settingSources` (`setting_sources` in Python) includes the source holding your `settings.json`, such as `"project"` for `.claude/settings.json`.